To learn the identifier and status of a newly started Claude Managed Agents session in Go, read them from the creation call's result. The Anthropic Go SDK's `client.Beta.Sessions.New` hands back a session object, here stored in the variable `session`, whose identifier is `session.ID` and whose status is `session.Status`.

```go
session, err := client.Beta.Sessions.New(ctx, anthropic.BetaSessionNewParams{
    Agent:         anthropic.BetaSessionNewParamsAgentUnion{OfString: anthropic.String(agent.ID)},
    EnvironmentID: environment.ID,
})
if err != nil {
    panic(err)
}
fmt.Println(session.ID, session.Status)
```